**I'm comparing several Claude models on a search benchmark. Can each model just grade its own answers? It would save me a config line.**

Keep the extra line. When a model acts as judge, the grader should stay fixed no matter which model is under test, because grading with the model under test makes scores incomparable across models. The Claude Cookbook's agentic search harness for the Messages API (Anthropic Python SDK) separates the two with distinct constants:

```python
MODEL = "claude-sonnet-5-5"
# Hold the grader model fixed so scores are comparable across the model under test.
GRADER_MODEL = "claude-opus-4-6"
```

To evaluate another model, change `MODEL` and leave `GRADER_MODEL` at `claude-opus-4-6`, so every set of answers goes through the same judge.